# How to audit your imports around the Claude Agent SDK for TypeScript

Releases 0.3.340 and 0.3.345 changed which packages and entry points an app should rely on. These steps suit an app that defines its own MCP (Model Context Protocol) tools and has a `SessionStore` adapter for keeping sessions.

**Step 1: Search for MCP SDK v1 imports.**

```sh
grep -rn "@modelcontextprotocol/sdk" src package.json
```

If `src` has matches and `package.json` has none, add the package to your own dependencies. Version 0.3.340 deprecated both the peer dependency and undeclared imports from it. A 0.3.x release at least 7 days after 0.3.340 swaps the peer for `@modelcontextprotocol/server` `^2.3.0`, which is MCP SDK v2, and removes the v1 package.

**Step 2: Leave your server and tool definitions as they are.** The arguments of `tool()` and of this call stay the same:

```ts
const server = createSdkMcpServer({ name, tools });
```

**Step 3: Flag code that reads `instance`.**

```ts
const mcpServer = server.instance;
```

The MCP SDK v1 server in this property was deprecated in 0.3.340. In the release that brings the v2 peer, it is a v2 server with a new type, so review anything typed against it.

**Step 4: Import the conformance helper in your adapter tests.**

```ts
import { runSessionStoreConformance } from '@anthropic-ai/claude-agent-sdk/testing';
```

Version 0.3.345 added this entry point as an alpha. The function tests a `SessionStore` adapter and isn't tied to a particular test runner.